**Q: My understanding is that the AWS API MCP Server only reads information from a handful of AWS services. Have I got that right?**

No, its listing in the Claude marketplace describes something broader on both points. The listing says that the AWS API MCP Server "acts as a secure bridge, enabling creation, updates, and management across all AWS services." By that description, an AI assistant connected to the server can create and update resources as well as manage them, and the stated scope is every AWS service. The word "secure" and the claim about coverage both come from the marketplace listing itself.